Two things live in the sandboxes of a brewery's inventory-reconciliation agent: spreadsheets saved under a `/workspace` volume and scratch files saved elsewhere. The agent is misreporting stock, and its developer wants it halted on the company's self-hosted Claude Managed Agents server.

A pause is a bodiless `POST` to the agent's `/pause` path:

```bash
curl "$ANTHROPIC_BASE_URL/v1/agents/agent_local_011CYm1BLqPXpQRk5khsSXrs/pause" \
  -sS \
  --fail-with-body \
  -X POST \
  -H "x-api-key: $ANTHROPIC_API_KEY" \
  -H "anthropic-version: 2026-10-21" \
  -H "anthropic-beta: managed-agents-2026-04-01"
```

The `x-api-key` header holds the server API key; with a single sign-on token, `Authorization: Bearer $ANTHROPIC_AUTH_TOKEN` replaces it.

The scratch files won't survive. Pausing ends the sandboxes of the agent's sessions, including idle ones, plus the sandboxes of coordinators' sessions where this agent is running a command. Unpausing restores none of their processes or logs, and no files outside a `/workspace` volume.